**The Baremetrics plugin for Claude: scope and tool set**

Baremetrics is a plugin listed in the Claude marketplace. Its listing describes it in one line: "Read-only access to Baremetrics SaaS analytics — metrics, customers, subscriptions, plans, charges, and events." SaaS stands for software as a service, and read-only means that Claude can look at the Baremetrics data through the plugin but cannot change it.

The plugin does its work through tools, the named operations that it makes available to Claude. There are 17, given here in the order of the marketplace listing:

1. `get_account`
2. `list_sources`
3. `get_metrics_summary`
4. `get_metric`
5. `get_metric_customers`
6. `get_metric_plans`
7. `get_cohorts`
8. `list_customers`
9. `get_customer`
10. `list_customer_events`
11. `list_subscriptions`
12. `get_subscription`
13. `list_plans`
14. `get_plan`
15. `list_charges`
16. `get_charge`
17. `list_events`

Metrics, the first data area in the description, has four tools of its own. Two of them, `get_metrics_summary` and `get_metric`, name metrics alone. The other two join the word "metric" to a second data area: customers in `get_metric_customers` and plans in `get_metric_plans`. Only the summary tool uses the plural "metrics" in its name, while the other three use the singular.

Directly after those four comes `get_cohorts`, the plugin's cohort tool. Cohorts are not among the six areas named in the one-line description, but they do have this entry in the tool list.